How does Claude learn that a film crew's call-sheet app can look up a forecast, and that the lookup needs a city? The developer has the function working and now has to describe it. In the Claude Messages API, each entry of the request's `tools` array describes one function with three fields. `name` identifies it, `description` says in words what it does, and `input_schema` lays out its arguments as an object with `properties` and a `required` list.

```json
{
  "name": "get_weather",
  "description": "Get the weather forecast for a city.",
  "input_schema": {
    "type": "object",
    "properties": { "city": { "type": "string" } },
    "required": ["city"]
  }
}
```

Here `city` is a string and is required. When Claude calls the tool, the response's `tool_use` block repeats the `name` and supplies an `input` object such as `{ "city": "San Francisco" }`. The definition is sent again in the second request.